The backlog for a wedding-planning assistant includes a two-week ticket: write and host middleware so Claude can use the actions that a venue-search partner publishes on its remote MCP server. The developer assigned to it would prefer not to operate another service.

Claude Platform's MCP connector may close the ticket. It connects Claude to remote MCP servers so that Claude can call their tools, and the developer doesn't have to run an MCP client of her own. The middleware on the ticket is that client.

Her case fits because the partner's server is remote, which is the kind of server the connector is for. It differs from custom tools, where Claude asks for a call and the developer's code runs the tool and returns the result. For actions already available on the partner's MCP server, she connects Claude to that server through the connector.